**Q: I'm building a cheat sheet. What are Claude Code's default keys for switching permission mode, model, fast mode and thinking?**

All of these actions are in `Chat`, Claude Code's keybinding context for the main chat input area:

| Action | Default | What it does |
| :- | :- | :- |
| `chat:cycleMode` | Shift+Tab | Cycles permission modes |
| `chat:modelPicker` | Meta+P | Opens the model picker |
| `chat:fastMode` | Meta+O | Toggles fast mode |
| `chat:thinkingToggle` | Meta+T | Toggles extended thinking |
| `chat:workflowKeywordToggle` | Meta+W | Dismisses or restores the `ultracode` keyword in the current prompt |

The last row is a related toggle that acts on the current prompt. To assign different keys, map keystrokes to these action names in a `Chat` block of `~/.claude/keybindings.json`.